Tom teaches yoga from a converted garage and runs his speakers together during class. Sometimes the whole set is too loud for the closing relaxation, and sometimes only the speaker by the door needs to come down or go silent.

The Sonos plugin for Claude works at both levels: it can set volume and mute on a single speaker or on a group. It lists four volume tools, split by whether they change or read the level and by whether they concern one player or a group. The two for changing volume are `adjust_player_volume` and `adjust_group_volume`, and the two for reading it are `get_player_volume` and `get_group_volume`. For Tom, the group tools match the case of the whole class, and the player tools match the case of the speaker by the door.